**Pairing session: why a `server-side-fallback-` header sits in a hand-written retry**

Two engineers were reading the refusal handler of a service that calls the Messages API on Microsoft Foundry (hosted on Azure).

**Noor:** The config sets the beta header to `server-side-fallback-2026-07-01`, but we write the retry ourselves to redeem fallback credit. That looks like a bug.

**Dmitri:** On Foundry it's allowed. Fallback credit is the beta where a refusal gives us a token and the retry on another model is billed as if the conversation had started there. Foundry lists four headers for it, the same four as the Claude API, and any one will do: `fallback-credit-2026-07-01`, `fallback-credit-2026-06-01`, `server-side-fallback-2026-07-01` or `server-side-fallback-2026-06-01`.

**Noor:** Could the team on Google Cloud copy this handler unchanged?

**Dmitri:** That depends on which offering they use. The two server-side fallback headers count for fallback credit on the Claude API, Claude Platform on AWS, Microsoft Foundry and Claude Models on Google Cloud (Anthropic managed). Google managed doesn't list them, and neither do Amazon Bedrock and Amazon Bedrock (bedrock-runtime). For shared code I'd switch to `fallback-credit-2026-07-01`.

**Noor:** Does the header name mean we should set `fallbacks` on the retry?

**Dmitri:** No. A retry that redeems the token can't set `fallbacks`. It carries `fallback_credit_token` and repeats the prompt, tools and thinking blocks exactly. Server-side fallback is for cases with no custom logic, and it applies the credit for you.

**Noor:** Which models can this handler work with on our hosting?

**Dmitri:** Azure-hosted Foundry lists four, with beta status on the Messages API: Claude Sonnet 5.6, Claude Sonnet 5.5, Claude Opus 5.5 and Claude Opus 5.